# Three gateway request formats compared for self-hosted Claude Managed Agents

With `inference.provider: gateway`, a self-hosted Claude Managed Agents server sends model calls to a model gateway that you name. The required setting `inference.gateway.format` (environment variable `CMA_INFERENCE__GATEWAY__FORMAT`) tells the server which request format that gateway accepts. Your choice changes how the URL is written and whether replies stream.

| Format | Rule for `inference.gateway.url` | Default of `inference.gateway.streaming` | Where a streamed call goes |
| --- | --- | --- | --- |
| `anthropic-messages` | The URL that receives model calls | `true` | The format's streamed call |
| `bedrock-invoke` | `{model}` marks the place of the model ID | `false` | The same URL plus `-with-response-stream` |
| `vertex-raw-predict` | Must end in `/{model}:rawPredict` | `false` | The same URL with `:streamRawPredict` replacing `:rawPredict` |

The URL (`CMA_INFERENCE__GATEWAY__URL`) is required for all three and has no default. Streaming (`CMA_INFERENCE__GATEWAY__STREAMING`) means that replies arrive while the model produces them.

One trap is specific to `vertex-raw-predict`. When you turn streaming on, don't write `:streamRawPredict` into the configured URL. Keep `:rawPredict` there, and the server makes the substitution for the streamed call.

The header that carries the gateway credential has its own pair of settings. Unless you change `inference.credentials.send_as.header`, that header is `Authorization`, and the word in front of the credential, set by `inference.credentials.send_as.scheme`, is `Bearer`. Naming any other header changes the scheme's default to none. Ask the gateway's owner two questions before you edit the settings file: which of the three formats it accepts, and which header it reads the credential from.